**Hi all! My extraction step has to call a tool every time, and I'd rather not leave that up to the model. Does the thinking mode I choose matter?**

It does. On the Claude API, forcing a tool call through `tool_choice` depends on how thinking is configured. Manual extended thinking, the legacy mode set with `thinking: {"type": "enabled"}` and a `budget_tokens` value, supports just two settings: `{"type": "auto"}` (the default) and `{"type": "none"}`. Neither forces a call. Adaptive thinking, set with `thinking: {"type": "adaptive"}`, accepts forced tool use, except on certain models that Anthropic lists as exceptions, so confirm that yours isn't among them. Where forcing is accepted, the response opens with the tool call and has no `thinking` block.